Repeated pauses during code execution call for three things in Python: resend the paused content, keep the container, and stop after a fixed number of requests. The loop below does this for the Claude Messages API, exiting once the stop reason is anything other than `pause_turn`. If all five requests pause, the last response is still paused. It does not apply to requests that enable Resumable Messages (beta), which continue by token.

```python
tools = [{"type": "code_execution_20250825", "name": "code_execution"}]
messages = [{"role": "user", "content": "Use the code execution tool to find the 1,000th prime number."}]
container_id = None
max_requests = 5

for _ in range(max_requests):
    response = client.messages.create(
        model="claude-opus-5-6",
        max_tokens=4096,
        messages=messages,
        tools=tools,
        container=container_id,
    )
    if response.stop_reason != "pause_turn":
        break
    messages.append({"role": "assistant", "content": response.content})
    if response.container:
        container_id = response.container.id
```